**Proxies that refuse CONNECT, and where session debug logs go, in Claude Code**

A proxy that does not accept CONNECT became a blocker for one Claude Code feature in release 2.1.326, because that feature's requests began going through a CONNECT tunnel. Behind such a proxy the feature stops and reports an error. Session debug logs produced with `--verbose` were redirected to `~/.claude/child-logs/` at the same time. Both changes belong to Remote Control.